**Q: Why is `client.getMediaStream()` giving me undefined in my Zoom Video SDK app? I call it right after `init()` so it's ready early.**

The early call is the cause. In the Zoom Video SDK, `client.getMediaStream()` works only after `client.join()`. The `build-zoom-video-sdk-app` skill in the Zoom plugin of Anthropic's knowledge-work-plugins repository flags calling it before joining as a common mistake and a silent failure, because it simply returns undefined. Move the call below the awaited join:

```javascript
const client = ZoomVideo.createClient();
await client.init('en-US', 'Global');
await client.join(topic, signature, userName, password);
const stream = client.getMediaStream();  // Works!
```

After that, `stream.startVideo()` and `stream.startAudio()` can be called on the returned stream.